`schema_enforcement_failed`, a `stop_reason` value that the Claude Messages API can return on models later than Claude 5.5, calls for two things from the application. First, discard the response. Second, leave any tool calls in it unexecuted. The value means that output generated under structured outputs or strict tool use failed to match the schema, so neither the content nor the tool calls should be used.